# Questions and answers: should you try MCP events in Claude Code?

**When did MCP events appear, and at what stage?**
The Claude changelog announced them on December 15, 2026, as a beta. Anthropic described the release as a test of a way for Claude Code to react to events coming from Model Context Protocol (MCP) servers.

**What would I use it for?**
It fits cases where you want Claude to act when something happens. Claude Code subscribes to events from an MCP server, and when one arrives, Claude can act on it. A finished build is the example Anthropic uses.

**Does it depend on the MCP server?**
Yes. Claude Code can subscribe to events from MCP servers that offer them, so check whether the server you have in mind provides events.

**What do I have to set up?**
Start Claude Code in a local terminal, using version v2.1.345 or later, with this environment variable:

```
CLAUDE_CODE_EXPERIMENTAL_MCP_EVENTS=1
```

**Can I count on it staying the same?**
Not necessarily. In Anthropic's words, "The beta may change as we learn from your feedback." If you need behavior that will not shift, weigh that statement before building on the feature.

**Where do bug reports and suggestions go?**
Anthropic asks users to open an issue on GitHub when something in the MCP events beta breaks or could work better.